**Session start fails because the device is managed**

An employee on a company-managed Windows machine picks a WSL 2 distribution in the Code tab of Claude Code Desktop, and the session fails to start, reporting that the device is managed. The organization's administrator is the person who controls this behavior. Not every managed device is affected, but organization management is a condition under which WSL sessions may not be available.